**When Claude says "move mouse", what code actually moves it?**

*I'm sketching the architecture for a Claude computer use agent and can't tell which box does what.*

Two components share the work. The tool implementations are integration code that translates an abstract request from Claude, such as "move mouse" or "take screenshot", into an actual operation in the virtual environment, so that is the box that moves the pointer. The agent loop is the program handling communication between Claude and the environment: it sends Claude's actions in and returns the results, such as screenshots and command outputs, to Claude. For a `left_click` call from `computer_toolset_20260801`, the loop hands over the request, the implementation performs the click, and the loop reports the outcome.